A session's `initial_events` array, which seeds a Claude Managed Agents (beta) session at creation, takes two event types: `user.message` and `user.define_outcome`. Every other type is refused. `user.tool_confirmation`, `user.tool_result` and `user.custom_tool_result` respond to an agent turn, and none exists yet. `user.interrupt` would have no turn to stop. `system.message` is also not accepted in a session's list.